**Going back to the old display**

Jun, a technical writer, tried Claude Code's flicker-free view for a week and wants the previous behavior back. A colleague, Amara, turned on the same view through an environment variable and wants out too.

The view is fullscreen rendering, a research preview in the Claude Code CLI, and turning it off depends on how it was enabled. Jun runs `/tui default`. Claude Code may first show an optional feedback prompt asking what made him switch. He can type a reason and press `Enter` to send it, or press `Esc` to skip. The CLI relaunches into the classic renderer whichever he chooses.

Amara has been launching this way:

```bash
CLAUDE_CODE_NO_FLICKER=1 claude
```

She turns fullscreen rendering off by unsetting `CLAUDE_CODE_NO_FLICKER`.